Two questions are holding up a technical lead at a travel booking startup. He does not know which of Anthropic's models suits an itinerary-change agent that must respond quickly on limited funds, and he has not yet worked out how to get the chosen one running and signed in on his team's Azure account.

Both appear among the learning goals of "Claude in Microsoft Foundry: Building agents for production", an on-demand webinar on claude.com. The first goal is choosing the right Claude model, judged against three things: the use case, the performance requirements, and the budget. The second is deploying and authenticating models quickly using Microsoft Foundry and Microsoft Azure. The two platforms matter here because Claude models are generally available in Microsoft Foundry, and authentication for them is handled through Azure.